**Did building with their own APIs change the design of Claude Managed Agents, or was it just a sanity check?**

It changed the design, according to product manager Jess Yan. She says the team reshaped API abstractions and the Claude Console UX several times based on what it learned building with its own primitives, meaning the product's basic building blocks. Yan claims even a multi-week doc review would never have surfaced those changes, and that they otherwise would have come up too late through user feedback. Prototyping did not replace direct inspection, though. In her words, "We still litigate shapes and run raw curl requests to make sure we're happy with the bare-metal experience." Claude Code is what takes her from a basic "hello world" test to a functional agent in the same sitting.